A transit agency is porting its service-alert monitor from a Python prototype to a Go backend, while a contractor maintains a PHP admin page and another team has a Java service. Field names copied from the prototype fail to resolve in all three.

The Claude Managed Agents (beta) SDKs spell session thread fields according to each language. A session thread is where one agent of a multiagent session works, and its events use these names:

| Field | Java | PHP | C# and Go |
| --- | --- | --- | --- |
| `session_thread_id` | `sessionThreadId` | `sessionThreadID` | `SessionThreadID` |
| `agent_name` | `agentName` | `agentName` | `AgentName` |
| `stop_reason` | `stopReason` | `stopReason` | `StopReason` |

Java and PHP agree on `agentName` and `stopReason`, but they differ on the thread ID: Java ends it in `Id`, and PHP ends it in `ID`. C# and Go share the same capitalized forms throughout.